**Q: If I loosen the network setting on the environment our #data channel uses in Claude Tag, does that touch only #data? Does it kick in mid-conversation?**

Check who else uses it first. Editing an existing Claude Tag environment, the sandboxed compute configuration that sessions run in, affects every Slack channel running on that environment. If three channels share it, all three get the looser setting. To widen access for #data alone, create a separate organization-shared environment, copy over the setup script and environment variables the work needs, and set it on that channel's page under **Advanced > Sessions > Environment**.

As for timing, environment changes reach new threads, so begin a new thread to work with the updated setting.